A design director wonders whether another three weeks of comments on a document would catch the problems in her team's developer product, or whether they should try using it themselves first. Jess Yan reports what happened on the Claude Managed Agents team. In "Product development in the agentic era," she says the team reshaped API abstractions and the Claude Console UX several times based on what it learned building with its own primitives, meaning the product's basic building blocks. By her account, even a multi-week doc review would never have surfaced those changes, and otherwise they would have come up too late through user feedback. Prototyping did not replace older checks: she says the team still litigates API shapes and runs raw curl requests to make sure it is happy with the bare-metal experience.